The key indicators for automating support with an LLM (large language model) such as Claude help a team decide whether to hand portions of its customer support process to a model. Anthropic's Claude Platform guide to customer support agents names five of them:

- High volume of repetitive queries
- Need for quick information synthesis
- 24/7 availability requirement
- Rapid scaling during peak periods
- Consistent brand voice